A contractor is upgrading a hotel booking chatbot to the `anthropic` Python SDK 1.x and finds several Amazon Bedrock clients created as plain `AnthropicBedrock()`. Since 1.x raises `ValueError` when no region is configured, pasting `"us-east-1"` into every call looks like the quick fix.

A check should come first. For each construction without `aws_region=`, look at whether the deployment supplies a region: env files, Dockerfiles, deployment manifests, or AWS profile config in the repository. Where it demonstrably does, the call needs no change. Where it does not, the call needs `aws_region=` or the `AWS_REGION` variable.

When the answer is unclear, the contractor should flag the call site for the owner and avoid guessing. Hardcoding `"us-east-1"` is right only once the owner confirms that this 0.x implicit fallback was the region actually in use. An `aws_region=` argument outranks the environment variables.